**`ant beta:worker poll --on-work`**

`ant beta:worker poll` with the `--on-work` flag starts a poller on your host for self-hosted Claude Managed Agents (beta) sandboxes. The poller claims work and runs the script you name, one time per work item it claims. Your script, known as the spawn script, then launches a sandbox that serves that single session.

```bash
ant beta:worker poll --on-work ./spawn.sh
```

Here `spawn.sh` is the file in which you write the launch logic.